**I'd like to log why a Claude message thread couldn't be continued. Where in the error is the reason?**

There isn't one. When the Claude Messages API can't continue a message thread (beta), you get a 404 with `error.details.error_code: "thread_not_found"` and no explanation. You have to infer the cause from context. Known causes include:

- The thread expired, which happens 5 minutes after its last request.
- The API didn't store the previous turn, for example because a fallback model wrote it.
- The new messages bring in something the stored conversation can't take, such as the first image in a conversation that had none.
- The request came from a different organization, workspace, user or service account than the thread's creator.

Recovery starts the same way for each: replay the full conversation in a new create request.